A developer's search tool for an appliance maker's repair manual seems to find matches, but all it prints is rows of decimals. The technicians can't tell which passage those numbers came from.

The cause is that only the embeddings, the numeric representations of each text chunk, were saved. In retrieval-augmented generation (RAG), getting back just the embedding numbers isn't useful. The search has to return the text that produced them, so the vector database should hold the original chunk text, or at least a reference to it, alongside each embedding.

The Claude Academy course "Building with the Claude API" does this in Python with its `VectorIndex` store:

```python
for embedding, chunk in zip(embeddings, chunks):
    store.add_vector(embedding, {"content": chunk})
```

Each search result then carries readable text in `doc["content"]`.